**Lining up an IAM policy with the workspace an app calls (Claude Platform on AWS)**

To make an AWS IAM policy allow or deny exactly the workspace that an application targets, no second identifier has to be looked up. Workspaces serve as the primary IAM resource on Claude Platform on AWS, and policies refer to them by ARN:

```text
arn:aws:aws-external-anthropic:us-west-2:123456789012:workspace/wrkspc_01AbCdEf23GhIj
```

The value after `workspace/` matches what the application's inference and resource requests pass in the `anthropic-workspace-id` header: the `wrkspc_`-prefixed workspace ID.